The Compliance API provides three capabilities: an Enterprise activity feed, chat retrieval and chat deletion. It is one of the controls that the Claude Academy AI-native SDLC playbook lists for platform teams. In the playbook's approximate rollout order, the Compliance API comes after monitoring and the analytics dashboard, and the security model is the only item after it.